The Zoom Video SDK iOS changelog is not bundled in the SDK package, according to the iOS versioning reference in the video-sdk skill of the Zoom plugin for Claude. That reference, kept in the anthropics/knowledge-work-plugins repository, says the changelog is hosted externally on the developer support portal. It raises the point twice: once as evidence about the package `zoom-video-sdk-iOS-2.5.0.zip`, and again under "Contradictions or drift to watch", where it states that "release details are external."